Two oddities show up on the failure chart of a pub-quiz question generator. Hosts who cancel a round are counted as API failures, and one oversized request crashed the process without being counted at all. The handler checks only for `Anthropic.APIError`.

Both oddities trace to errors in the Anthropic TypeScript SDK that come from neither a failed connection nor an error response:

- `APIUserAbortError` is thrown when the app aborts a request through an `AbortSignal` in the `signal` request option, or calls `abort()` on a `client.messages.stream()` stream. The `APIError` check matches it, which inflated the chart.
- `AnthropicError` means the SDK itself failed, for example by refusing a long non-streaming request. It is the parent class of `APIError`, so the `APIError` check misses a plain `AnthropicError`.

The generator needs a branch for `APIUserAbortError` ahead of its `APIError` branch, and one for `AnthropicError` after it.